Step 2 of the `modernize-transform` command, in Anthropic's Code Modernization plugin, is the idiomatic transformation. Claude is told to write the implementation in `modernized/$system/$module/src/main/` as a senior engineer in the target stack would from the specification, not from the legacy structure. It must not mirror COBOL paragraphs as methods or keep names like `WS-TEMP-AMT-X`, and should use the target's idioms: records, streams, injection and proper error types. The code includes the domain model, service logic, API surface and configuration, with a short comment linking each class to the rule IDs it implements.